# Decision Guide: AI Catalog, MCP Server Card or `server/discover`

Three mechanisms help a Model Context Protocol (MCP) client learn about a remote server. SEP-2127, the proposal created on 2026-01-21 that introduced MCP Server Cards and reached Final status, gave each a distinct role.

**You have only a domain.** Start with the AI Catalog, a decentralized, protocol-agnostic mechanism for identifying AI artifacts. The catalog is responsible for domain-level discovery, and one of its entries can link to or embed an MCP Server Card.

**You need to know where and how to connect.** Read the Server Card, a metadata document that describes an MCP server. It holds the MCP-specific identity and connection details that a client uses to connect and start performing MCP operations. Card discovery is out-of-band and HTTP-oriented, and the metadata is public, cacheable and indexable. The `server/discover` RPC cannot do this job, because a runtime mechanism becomes available only once the client already knows where to connect. That gap before a transport is chosen or opened is the reason Server Cards exist.

**You have an endpoint that is known and reachable.** Call `server/discover`. It provides live, in-protocol discovery and works consistently across transports.

**You have both a card and a live response.** The two overlap in identity, endpoint and protocol-version metadata, and they SHOULD remain aligned. When the values differ, the client SHOULD prefer the ones that `server/discover` returns live.

| Situation | Mechanism |
| - | - |
| Finding the servers on a domain | AI Catalog |
| Getting connection details before connecting | Server Card |
| Asking a reachable endpoint directly | `server/discover` |